**Porting a stateless tool loop to message threads**

Stateless Claude Messages API code appends Claude's last reply to the history and sends it back before the tool results. Once the server stores the conversation through the beta `thread` field, that reply is already there, and opening the next request with it produces an error. Save the reply in your own copy, but leave it out of what you send. A message thread continue request normally begins with a `user` message holding the next turn or the `tool_result` blocks for the last `tool_use`.